**Measuring a system prompt change after a Claude Code cache miss**

A changed system prompt is one of the likely causes that Claude Code can report for a prompt cache miss, a request that re-processed content the cache already held. In that case the diagnosis sent to your status line script also says how much the system prompt's length changed. The unit is characters, not tokens. With Claude Code v2.1.260 or later, look for the cause name `system_prompt_changed` in the `causes` array of `prompt_cache.last_miss_cause`. The length difference is in the same object, under `system_char_delta`.